`BetaAutoResumeMiddleware`, the Anthropic Ruby SDK's beta middleware for finishing turns that stop early, must be added to `middleware` directly. A message thread then resumes its turns within the same limits. If you wrap it in another middleware, threads do not resume and tool runners ignore its limits. It does not apply to requests that set `thread` themselves, to `count_tokens` or to batches. If one of these needs the `resumption-2026-10-08` beta, pass it in `betas`.

```ruby
client = Anthropic::Client.new(middleware: [Anthropic::BetaAutoResumeMiddleware.new(max_resumes: 3)])
```